**The help button in the Form Completion Assistant quick start**

The help button in the Zoom plugin's Form Completion Assistant quick start (Anthropic's knowledge-work-plugins repository) begins a Zoom Cobrowse SDK session. A click sends a POST to a server endpoint, `/api/form-assistance-token` in the example, carrying `role: 1`, the form type, the current step and a user ID. The returned token goes to `start` on `sessionRef`, the variable holding the stored session object.

```javascript
const response = await fetch("/api/form-assistance-token", {
  method: "POST",
  headers: { "Content-Type": "application/json" },
  body: JSON.stringify({
    role: 1,
    formType: "loan_application",
    currentStep: currentStep,
    userId: getOrCreateUserId()
  })
});

const { token } = await response.json();
sessionRef.start({ sdkToken: token });
```